An on-call alerting service written in Go asks Claude to summarize incident chatter. The developer digs the text out of each reply and unmarshals it manually, and the step fails whenever a key is spelled differently.

Structured outputs make Claude's JSON follow a schema, and the Claude Go SDK can build that schema from a struct. This struct route is in beta, so it goes through `client.Beta.Messages.New`. Declare the struct with `json:"..."` tags, create a variable of it, and pass a pointer to the variable as `Schema`. The SDK generates and transforms the JSON schema, then unmarshals the response into the same variable.

```go
type Incident struct {
	Service  string `json:"service"`
	Resolved bool   `json:"resolved"`
}

client := anthropic.NewClient()

var incident Incident
_, err := client.Beta.Messages.New(context.Background(), anthropic.BetaMessageNewParams{
	Model:     anthropic.ModelClaudeOpus5_6,
	MaxTokens: 1024,
	Messages: []anthropic.BetaMessageParam{
		anthropic.NewBetaUserMessage(anthropic.NewBetaTextBlock("Summarize: checkout was down, now fixed.")),
	},
	OutputConfig: anthropic.BetaOutputConfigParam{
		Format: anthropic.BetaJSONOutputFormatParam{Schema: &incident},
	},
})
if err != nil {
	panic(err)
}
```